**Can a Ruby Claude tool end with a Hash or an Integer as its last expression? That would be the idiomatic thing.**

Convert it to a string first. With the beta tool runner in Anthropic's Ruby SDK, the `call(input)` method of an `Anthropic::BaseTool` subclass returns a string: use `.to_s` for a number and `JSON.generate` for structured data. On the input side, the fields Claude filled in are read as methods, such as `input.a`.

```ruby
class CalculateSumInput < Anthropic::BaseModel
  required :a, Integer, doc: "First number"
  required :b, Integer, doc: "Second number"
end

class CalculateSum < Anthropic::BaseTool
  doc "Add two numbers together"
  input_schema CalculateSumInput

  def call(input)
    (input.a + input.b).to_s
  end
end
```

A weather tool with several values to report would finish its `call` with `JSON.generate({temperature: "20°C", condition: "Sunny"})` instead.